A helper function in a legal-pad-to-spreadsheet transcription tool receives a ready-made Anthropic client as an argument. It needs to adjust one monitoring setting, so its author pasted a second copy of the settings dict into the helper, and the two copies have already drifted apart.

The duplicate is unnecessary. An existing client in the Anthropic Python SDK exposes its OpenTelemetry tracing configuration as `client.open_telemetry`. That value can be unpacked with `**` into a new dict, changing one setting and keeping the rest:

```python
def tagged(client, conv_id):
    return client.with_options(
        open_telemetry={**client.open_telemetry, "conversation_id": conv_id}
    )
```

The helper now reads its starting values from the client it was handed. This matters with `with_options()`, which returns a copy of the client and replaces the whole `open_telemetry` option, so any setting missing from the new dict does not carry over.